An internal help assistant at a software company should open a vendor's docs site, click around and report how to get started. Its developer has begun hand-writing separate tool definitions for clicking, typing and scrolling.

The browser use tool on the Claude API already defines these operations. Starting its loop takes two things in a Messages API request: the `browser_toolset_20260801` entry in `tools`, with no `name`, and a user prompt that calls for working with webpages. Other tools can sit alongside the entry. With the Python SDK:

```python
client = anthropic.Anthropic()

response = client.messages.create(
    model="claude-opus-5-6",
    max_tokens=2048,
    tools=[{"type": "browser_toolset_20260801"}],
    messages=[
        {
            "role": "user",
            "content": "Open example.com/docs and tell me how to get started.",
        }
    ],
)
```

That one entry gives Claude 27 member tools by default, including `navigate`, `read_page` and `left_click`. The application runs each resulting call against its own browser.